A developer who wants the shell to complete commands for `ant`, Anthropic's Claude API command-line tool, can get that in four shells: zsh, bash, fish and PowerShell. The shell names that `ant` expects are `zsh`, `bash`, `fish` and `pwsh`. One detail matters to PowerShell users: if the leading argument loses its quotes, PowerShell takes it for a variable and discards it. The command that generates completion is `ant '@completion'` followed by the shell name, for example:

```sh
ant '@completion' pwsh
```